**`mcp_authentication_failed_error` in the Sentry triage quickstart**

`mcp_authentication_failed_error` has two likely causes in the Sentry triage quickstart (`anthropics/claude-quickstarts`), depending on timing. On the first run, the organization is probably rejecting the user-bound MCP OAuth token through SSO enforcement or a similar policy. The org-issued token it would accept needs the `Sentry-Bearer` scheme, which the Managed Agents vault cannot send. After runs that used to work, the error means refresh failed because the grant was revoked or the upstream session lapsed. In that case `mcp-oauth-validate` shows the failing step, and the fix is to archive the credential and re-run `./agents/setup.sh`.